The gray text in the input of a newly opened Claude Code session often mentions files you touched lately, because Claude Code chooses that example command from the project's git history. Later in the session the basis changes to your conversation: once Claude has answered, you may be offered a next prompt, for instance the following step of a request with several parts. Both belong to the prompt suggestions feature. Claude Code skips individual suggestions in some situations, including plan mode and after a response that ended in an error.